The command `helm show values`, given the address from which the Claude Enterprise MCP tunnel chart is installed, lists all of the chart's values. Two of them apply to tainted Kubernetes nodes: `tolerations`, plus `nodeSelector` to keep the pods on those nodes. The Helm instructions also serve installs managed with Argo CD or `kubectl apply`, except where instructions are given for that tool by name.